A film studio's engineer is writing a runbook for its shoot-scheduling assistant and needs the closing tasks for the day someone deploys with another team's connection details. For a Claude Enterprise MCP tunnel, correcting a domain or ID ends with five steps, in this order:

1. An Owner revokes the setup tokens obtained for the correct tunnel. On Helm, delete any `tunnel-setup` Secret.
2. Compare certificate authority (CA) fingerprints with the wrong tunnel's installs.
3. An Owner revokes credentials on the wrong tunnel, keeping any that its installs still use.
4. On Helm, delete the old connect token Secret if it was replaced. Keep `mcp-tunnel`.
5. With Argo CD, restore `setup.skip` and automated sync.

Step 1 is always done. Steps 2 and 3 are skipped unless another tunnel is involved. Research preview tunnels follow this procedure only on release 3.0.0 or later.